**Q: I built the Claude apps gateway image with a plain `docker build`, and Cloud Run won't take it. What did I miss?**

Check two flags. Cloud Run requires linux/amd64, so pass `--platform=linux/amd64`. Cloud Run also rejects a buildx OCI image index, and `--provenance=false` avoids producing one. The image should use the `linux-x64` glibc binary and follow the gateway's container image requirements. Create the Artifact Registry repository, build, and push:

```bash
gcloud artifacts repositories create claude-gateway \
  --repository-format=docker --location="$REGION"
gcloud auth configure-docker "${REGION}-docker.pkg.dev" --quiet

docker build --platform=linux/amd64 --provenance=false \
  -t "${REGION}-docker.pkg.dev/${PROJECT_ID}/claude-gateway/gateway:<version>" .
docker push "${REGION}-docker.pkg.dev/${PROJECT_ID}/claude-gateway/gateway:<version>"
```

`PROJECT_ID` and `REGION` are your GCP project and region. The gateway's image is pulled from this repository at deploy time.